`type`, `name` and `url` are the three fields of an entry in the `mcp_servers` array of a Claude Managed Agents agent, and each one is required. `type` is `"url"`. `name` must be unique, and `mcp_toolset.mcp_server_name` refers to it. `url` is the endpoint of the MCP (Model Context Protocol) server, reached over Streamable HTTP transport. No auth field exists on the entry.

```json
{ "type": "url", "name": "linear", "url": "https://mcp.linear.app/mcp" }
```